After a reorganization at a game studio, administrator Mei-Ling removed two old team groups. When she next asked the API which groups had their own Claude Code configuration, both removed teams were still listed, while the organization's default configuration appeared nowhere. She suspected a caching bug.

Both results are how `GET /v1/organizations/claude_code/managed_settings/rbac_groups` is meant to work. This endpoint of the Claude Code Managed Settings API (beta, Claude Enterprise organizations only) lists RBAC Groups, meaning role-based access control groups, that have managed settings. A deleted group stays in the list as long as it still has settings. The default settings are always left out.

Mei-Ling can spot the removed teams by their `rbac_group_status`, whose `type` is `deleted`. She should not read the absence of the default settings from this list as a sign that none exist.